**Transcripts remain until deleted**

A transcript from a Claude Managed Agents (beta) session persists until you delete it, since a session is a stateful resource. That holds for sessions with a budget (a hard spend cap) as well. For work through `/v1/sessions`, `/v1/agents` and `/v1/environments`, Managed Agents is not eligible for zero data retention (ZDR), apart from self-hosted Managed Agents under Legacy ZDR.